**Does `claude://code/new?branch=main` work by itself?**

Not for selecting the branch. In a `claude://code/new` link to the Claude mobile app on iOS or Android, the optional `branch` parameter pre-selects a branch for the new Claude Code session, but it requires the `repo` parameter. Pass them together:

```
claude://code/new?repo=anthropics%2Fclaude-code&branch=main
```

Here `repo` names the GitHub repository in owner/name format with the slash encoded as `%2F`, and `branch` picks `main`. Be aware that `repo` is ignored if the repository isn't in your connected GitHub account. Both values must be URL-encoded, and your account needs Claude Code access for the link to work.